**Q:** I installed the PR Review Toolkit. I take it I have to memorize each agent's name and call it explicitly?

**A:** You don't have to. With Anthropic's PR Review Toolkit plugin installed, you ask a question that matches an agent's focus area, and the plugin's README says that Claude automatically triggers the appropriate agent. It gives three examples:

```
"Can you check if the tests cover all edge cases?"
→ Triggers pr-test-analyzer

"Review the error handling in the API client"
→ Triggers silent-failure-hunter

"I've added documentation - is it accurate?"
→ Triggers comment-analyzer
```

None of these requests names an agent. If an agent fails to run, the README's troubleshooting advice is to be more specific, mention the agent type explicitly, or reference the specific concern, such as "test coverage".